An interior-design assistant runs its free plan on Claude Haiku 5.5, and the founder wants paid plans backed by other Claude models. The developer must report what each costs and whether the upload and reply limits need rewriting.

Base prices are per million tokens, input then output:

| Model | Price | Comparative latency |
| :-- | :-- | :-- |
| Claude Sonnet 5.6 | $2 / $10 | Fast |
| Claude Opus 5.6 | $4 / $20 | Moderate |
| Claude Fable 5.2 | $8 / $40 | Moderate |

For reference, Claude Haiku 5.5 starts from $0.10 / $0.50 and is rated Fastest. Latency ratings are relative to the current lineup, and real timing depends on prompt length, output length, and thinking effort.

The token limits can stay as they are: all four models have a 1M token context window and a 128K max output on the synchronous Messages API.